**Read-only credentials in the Claude Tag API**

The Claude Tag API, a beta for Claude Enterprise organizations only, manages the credentials stored in a Claude Tag Bundle. Every credential in a response carries a Boolean field named `read_only`. When it is `true`, the API still returns the credential on a read, but it refuses an update or a delete with status `400` and the error code `credential_read_only`. People edit and remove these credentials in claude.ai.

The name invites a misreading. The flag is about what this API is allowed to change on the credential record. It makes no statement about what Claude can do, so `read_only: true` is not evidence that Claude is limited to reading data from the service behind the credential.

Three situations make a credential read-only.

The first concerns its type. The API can add four kinds of credential, identified by `auth.type`: `bearer`, `basic`, `gcp_service_account_key` and `oauth2_jwt_bearer`. A credential with any other type is read-only. `aws_sigv4` and `oauth2_authorization_code` are two such types.

The second concerns its settings. A credential may hold a setting for which the API has no equivalent. A restriction on HTTP methods is one example, a different port is another, and additional JWT claims are a third. A credential of a supported type becomes read-only if it has such a setting.

The third concerns its state. If Claude cannot use the credential because approval is still pending, or because the credential is not enabled in claude.ai, it is read-only as well.

A developer who sees `read_only` set to `true` can therefore check type, settings and state in turn. Any one of the three is enough.